**Where's the signup form for running Claude Managed Agents on our own infrastructure? I've been clicking around and can't find it.**

The route to access runs through people: contact your Anthropic account team and request access to self-hosted Claude Managed Agents. Before you do, check whether you already belong to a Claude Console organization that has access. If so, sign in to the Claude Console at https://platform.claude.com, switch to that organization, and reload the self-hosted documentation page you were trying to view. If none of your organizations has access, the request to your Anthropic account team is the step to take.